# Troubleshooting: Claude Code asks again after "Yes, and don't ask again"

**Symptom.** You approved an action earlier in a Manual mode session, or expected to approve it for good, and Claude Code still shows a permission prompt.

**Cause 1: the action was a file edit.** In Manual mode, reading files or running Grep inside the working directory and additional directories needs no approval, but editing and writing do, apart from files such as Claude Code's own plan and auto memory files. An edit approval holds only until the session ends and is never saved to a settings file, so a new session asks again.

**Cause 2: the scope differs.** Saved approvals are permanent but bounded. Bash is remembered per repository and command, WebFetch per repository and domain, and WebSearch per repository. A different command, domain, or repository isn't covered.

**Cause 3: the prompt had no lasting option.** Some prompts offer only a one-time approval, for example those for `watch` or `find -delete`.

**Cause 4: the rule is stored somewhere else.** Normally a permanent approval goes into `.claude/settings.local.json` at the git repository root. From a worktree, the path resolves to the main checkout, and the rule then covers future sessions anywhere in the repository, including subdirectories and worktrees. In some cases, such as on Windows or outside a git repository, Claude Code doesn't use the repository root.

**How to check.** Run `/permissions`. The dialog lists every permission rule beside the `settings.json` file that it comes from, which shows whether your approval became a rule and where it lives. If auto mode is available to the session, an **Auto mode** tab also displays the auto mode classifier rules.